**`*-review.googlesource.com` in Claude Code**

`*-review.googlesource.com` is used for Gerrit change lookup. It comes into play when a Claude Desktop Code tab session starts or resumes on a trusted checkout whose `origin` is a `googlesource.com` host. Claude Code then asks that host's `-review` server anonymously, once per start or resume, for the open change matching HEAD's `Change-Id`. Other session types skip the lookup, and Claude Code contacts no other Gerrit host. The lookup is optional, and `CLAUDE_CODE_DISABLE_NONESSENTIAL_TRAFFIC` disables it.